Speed of work is the benefit that early adopters of frontier AI in life sciences are said to be seeing, with real gains in how quickly they can work. The people being given these tools are scientists and regulatory teams. This is Anthropic's description of the industry, made in the opening lines of its Enterprise AI Transformation Guide for Life Sciences.